**Q: What pushed JetBrains to integrate Claude Agent? Was there evidence behind the decision?**

Anthropic's case study on JetBrains points to three things. First, JetBrains' internal benchmarks consistently showed Claude's superior performance in code generation, documentation and refactoring tasks. That finding comes from JetBrains' own testing, and the case study gives no scores and names no Claude model version for it. Second, JetBrains had observed strong developer demand for an open AI ecosystem since launching Junie, its Claude-powered first-party coding agent, in April 2025. Third, Claude Code was gaining traction as a leading standalone agent. Together these led JetBrains toward Claude Agent, a coding agent built on Anthropic's Claude Agent SDK and available directly inside JetBrains IDEs.